Looking up Medicare coverage policies (NCDs and LCDs), validating diagnosis codes and verifying a healthcare provider via NPPES are three checks in a payer's prior authorization review. Each is served by its own MCP server: the CMS Coverage MCP Connector, the ICD-10 MCP Connector and the NPI MCP Connector, respectively. All three are prerequisites of `prior-auth-review-skill`, which Anthropic publishes in its GitHub repository anthropics/healthcare.